Workload Identity Federation tokens are subject to a Claude Platform organization's IP allowlist (beta) exactly as API keys are. These short-lived tokens change how a request authenticates, but the request's public IP address is still compared with the organization's listed ranges. On the Claude API, that check covers six endpoints for both credential types: Messages, Message Batches, Token counting, Models, Files, and Skills.